**What is listening inside the browser's container?**

Take stock of the services bound to `localhost` in the container where Claude's browser runs. A DevTools port there exposes a list of open tabs and a control address for every one of them, and a web page can get to it, or to any other loopback service, when all your network rules sit outside the container. Cloud firewalls and Kubernetes NetworkPolicy are the externally enforced rules with this blind spot. Keep it in mind when deploying the browser toolset, which is in beta in Anthropic's TypeScript and Python SDKs.